An investigation closed on the wrong cause, backed by a spurious correlation that was presented with confidence, is one consequence of misaligned clocks that the Claude for Manufacturing file `time-config.md` spells out. The risk arises because four kinds of data (sensor, inspection, production and maintenance) have to be placed on one timeline around the event. In the plugin, the skill that does this alignment is `root-cause-capa`.